A data-pipeline company wants to see which shell commands and file operations slow down its schema-migration agent. Its observability dashboard shows no entries for those steps, and an engineer is about to wrap every tool in hand-written timers.

The agent runs on Claude Managed Agents (beta) with a self-hosted sandbox, so bash, file operations and code execute in the company's own container. For tools that the sandbox runs, the Claude API emits no OpenTelemetry tool spans (a span is one timed operation in a trace). They come from the SDK environment worker, which emits them in its own process in the Python, TypeScript and Go SDKs. The tool spans are grouped under a single `anthropic.environment.work` span for each work item.

The engineer can drop the timers, register a tracer provider in the worker process, make sure the sandbox can reach the tracing backend, and look under `anthropic.environment.work`.